# Review comments on a Docker Compose upgrade of an MCP tunnel

A pull request upgrades a Claude Enterprise MCP tunnel that runs on one Docker Compose host. Its description reads: "Looked up the newest digests in the registry and set them for `PROXY_IMAGE` and `TUNNEL_CLIENT_IMAGE` in `.env`. Our proxy image is the custom one with the forward proxy's CA, now switched to the stock digest."

**Comment 1: where the digests came from.** Registry values can't be trusted to identify the intended release, since older signed releases pass signature verification too. Take the chart version and the three `sha256:` digests from the MCP tunnel releases page. That page also publishes a new `--certificate-identity-regexp` value if the signing identity ever changes.

**Comment 2: no verification is recorded.** The Helm chart, `tunnel-gateway` and `tunnel-client` must all pass cosign verification before any file changes. With fewer than three passing, the release isn't deployed. With three, deploy by those digests, or copy the release to a private registry if one is in use.

**Comment 3: the custom image.** An image with a forward proxy's certificate authority (CA) added has to be rebuilt on the new release, with its new digest pinned. In `.env`, keep that freshly pinned image. Any other image gets the new release's digest.

**Comment 4: `PROXY_IMAGE` has a second use.** The daily renewal also runs the image named there, which is why only verified or self-built digests belong in these variables.

**Comment 5: rollout.** To keep this single host serving during the upgrade, use the procedure that applies the change with no gap, then test with a tool call.